# How to clear a pending approval before running `claude plugin` commands from a script

Claude Code's server-managed settings (Claude for Teams and Enterprise) may contain items that wait on a security approval dialog. A scripted plugin command can be unable to answer it.

**1. Determine whether the command can read the keyboard.** On Windows it can't once its input is piped or redirected. On macOS and Linux it can't when input is piped or redirected and `/dev/tty` also can't be opened. If output is piped or redirected too, Claude Code treats the command as a non-interactive run, which follows different rules from step 2.

**2. Predict the outcome.** For a command that prints to a terminal without keyboard access, where Claude Code doesn't wait for the settings fetch at startup, the delivered settings stay unapplied. Cached settings let the command proceed on the last-approved settings. With no cached settings, a command that changes plugins or marketplaces stops with an error.

**3. Open an interactive session in a terminal.** The pending dialog appears here:

```
claude
```

**4. Answer the dialog.** If an error closes it first, or the interactive session can't display it, Claude Code leaves the delivered settings unapplied and retains the last-approved ones. It presents the dialog in the next session capable of showing it, so start another.

**5. Know where the approval is stored.** Claude Code writes it to the configuration directory, which is `~/.claude` unless `CLAUDE_CONFIG_DIR` is set. What gets recorded there varies with the credential used by the settings fetch.